**On a message thread continue request, which fields do I repeat and which do I drop?**

Repeat the fixed fields and drop `system` and `tools`. For a hand-written message thread on the Claude Messages API (beta `message-threads-2026-08-12`), the create request starts the server-side conversation and each continue request extends it. In the continue request, set `model`, `max_tokens` and the top-level `cache_control` to the same values that the create request used. In Python, if you created the thread with these arguments, pass them unchanged on every continue:

```python
model="claude-opus-5-6", max_tokens=16000, cache_control={"type": "ephemeral"},
```

The `system` and `tools` fields work the other way: they belong on the create request only, and including either on a continue request is a 400. What changes between the two calls is `messages` (new ones only) and the `thread` value.